Screenwriters using a script-formatting app wait with nothing on screen while Claude composes a long scene and hands it to a Python function. The app already uses the tool runner in the Claude API's Python SDK, a helper in the `client.beta` namespace that calls tool functions on the app's behalf.

Two settings make the scene appear as it is written. `stream=True` goes to `client.beta.messages.tool_runner(...)`, so every iteration yields a stream. `@beta_tool(eager_input_streaming=True)` goes on each tool, so its input streams while Claude generates it.

```python
@beta_tool(eager_input_streaming=True)
def save_scene(title: str, text: str) -> str:
    """Save a finished scene."""
    scenes[title] = text
    return "saved"

runner = client.beta.messages.tool_runner(
    model="claude-opus-5-6",
    max_tokens=64000,
    tools=[save_scene],
    messages=[{"role": "user", "content": "Write the rooftop scene"}],
    stream=True,
)
```

With eager streaming the server stops validating the input. Input that cannot be parsed raises `ValueError` while a turn's stream is iterated, so the `for ... in runner` loop needs a `try` around it.